**How to see fewer permission prompts in Claude Code 2.1.111**

Version 2.1.111 of Claude Code, Anthropic's terminal coding agent, changed several things about when a permission prompt appears and how permission rules match. These steps go through them.

1. **Know which commands no longer prompt.** From 2.1.111, a read-only bash command containing a glob pattern (a wildcard such as `*`) runs without a permission prompt. So does a command that starts with `cd <project-dir> &&`. An example of the first kind:

```bash
ls *.ts
```

2. **Run the new skill.** Type `/less-permission-prompts`. The skill scans your transcripts for common read-only Bash and MCP tool calls, then proposes a prioritized allowlist for `.claude/settings.json`.

```
/less-permission-prompts
```

3. **On Windows, check rules that use drive letters.** This release made permission rules with drive-letter paths correctly root-anchored. Two paths that differ only in the case of the drive letter are now recognized as one path. The Windows fixes also made `CLAUDE_ENV_FILE` and SessionStart hook environment files apply, where they had earlier been a no-op.

4. **Drop the auto mode flag.** Auto mode no longer needs `--enable-auto-mode` as of 2.1.111. The release also made auto mode available to Max subscribers, on the condition that they are using Claude Opus 4.7.